`GetAlerts` is the tool in the C# Model Context Protocol (MCP) quickstart weather server that gets weather alerts for a US state code. It queries the National Weather Service API at the path `/alerts/active/area/{state}`, converting the code to uppercase with `state.ToUpperInvariant()`. The request goes through `ReadJsonDocumentAsync`, the server's own `HttpClient` extension method that fetches a URI and parses the JSON response.

```csharp
using var jsonDocument = await client.ReadJsonDocumentAsync($"/alerts/active/area/{state.ToUpperInvariant()}");
```